**Q: I'm scanning the tool names for the Taktile connector in Claude and there seems to be a pattern. How are they organized?**

Each tool name starts with a prefix for its area of Taktile, followed by a double underscore and then the action. The Taktile connector's listing in the Claude marketplace shows prefixes such as `agents__`, `ai__`, `audit__` and `case_management__`. One example from each:

```
agents__list_agents
ai__get_quotas
audit__list_events
case_management__get_case
```

The separator matters when a name has several underscores. In `case_management__get_case`, single underscores join words, and the double underscore divides the area, `case_management`, from the action, `get_case`.